Priya runs IT for a logistics company and spends every Monday adding new hires to the company's Anthropic organization one at a time. Her HR system already knows each new hire's email address, and she wants a script to send the invitations.

The Claude API has an endpoint for this. Create Invite, listed among the beta organization endpoints, invites a user to join the organization by email. Her script sends a POST request to `/v1/organizations/invites` on `https://api.anthropic.com` for each new hire:

```bash
curl https://api.anthropic.com/v1/organizations/invites \
    -H 'Content-Type: application/json' \
    -H "Authorization: Bearer $ANTHROPIC_API_KEY" \
    -d '{"email": "user@example.com", "role": "user"}'
```

A successful call returns an invite object that describes the invitation for that email address.